"Choose a specific model" is the option in a Claude Enterprise organization's Default model setting that names one model as the starting point for new conversations. It does not pin that exact version permanently: when a newer version of the model is released, the default may move to it. The Models page in Organization settings shows the date in advance, and the organization can opt out of the update.